Suppose a working group member in the Model Context Protocol (MCP) project finds that her role is recognized in one project system but not in another, and that a similar request needed sign-off in one place and none elsewhere. She starts keeping notes on which system follows which rule. The MCP Infrastructure Working Group, which implements governance decisions through standard tools and workflows, treats that kind of mismatch as something to remove. One of its success criteria is that the same roles and approval rules are applied consistently across supported systems. The criterion covers supported systems, and it concerns applying the rules, not writing them: deciding who holds a role or changing approval requirements is out of the group's scope. Her notes fit the Infrastructure Working Group discussion on MCP's Discord.